Preventing shell injection is the reason given for swapping one function call for another: using `execFileNoThrow()` in place of `child_process.exec()`. A user might see this suggestion as a warning when Claude attempts to write code with an unsafe `child_process.exec()` call. It is one of the example warnings listed for Security Guidance, a plugin in the Claude marketplace.